Skills and Model Context Protocol (MCP) servers can be combined in two general ways, according to Anthropic. One is to bundle the skills and the MCP servers together as a plugin. The other is to distribute skills from an MCP server or publish them alongside it. In both patterns the MCP server gives an agent access to external tools and data, while the skill teaches the agent how to use those tools.